**While waiting on the user, can I resume a deferred session with a quick "still waiting" message? I figured the pending call would just sit there.**

Don't attach a message. In Claude Code, when you resume a `claude -p` session whose tool call was deferred and the answer still isn't available, your `PreToolUse` hook may return `"defer"` again. The catch is the prompt: if that resume included one, Claude responds to it without the tool's result and doesn't run the call.

Keep resuming with no prompt at all until the hook is ready to give a final decision, either `"allow"` or `"deny"`.